Finding out whether an application's earlier reasoning stays valid on a Claude model with preserved thinking means resending the whole conversation, every thinking block verbatim, along with its `system` and `tools`. The call goes to `POST /v1/messages`, names the target model, and carries the beta header `anthropic-beta: thinking-binding-controls-2026-08-01`. The body pairs adaptive thinking with the binding setting:

```json
{"model": "<the target model>", "max_tokens": 4096,
 "thinking": {"type": "adaptive", "block_binding": {"prefix_mismatch_behavior": "drop_block"}},
 "system": ..., "tools": [...], "messages": [...]}
```